An "unknown value" exception crashed the importer at a used-book reseller. Its enum for website rules applied to Claude in Slack had the members `allow` and `block`, named after the way the team talks about the rules.

The importer reads Claude Tag rule events from the Activity Feed: `ccr_agent_proxy_rule_created` and `ccr_agent_proxy_rule_updated`, which describe a domain entry after a change. Their `action` field is `allow` for an allow entry, but a block entry is written as `deny`. A third value, `require_approval`, marks an entry that requires approval. A Python lookup covers all three:

```python
ACTION_LABELS = {
    "allow": "allow entry",
    "deny": "block entry",
    "require_approval": "entry that requires approval",
}
```

The feed records these events while the Compliance API is on. The Claude Tag API itself is in beta and available to Claude Enterprise organizations only.